**Why Slack channels answer "Claude is disabled in this channel"**

When every @-mention of Claude in a Slack channel returns "Claude is disabled in this channel", yet members with a connected Claude account can still talk to Claude in one-to-one direct messages, one setting on the Team plan produces exactly that pattern. An admin has turned off **Respond in channels** on the Claude Tag **Slack** page. Claude Tag is the product behind `@Claude` in Slack, and this is the switch for silencing it in channels while leaving those direct messages running.